**Q: Some material I want taken down is showing up when Claude searches the web. Where would I even start with that? Is it the regular support contact?**

Removal requests have their own page. For content removal related to web search in the Claude apps, visit "Report, block, and remove content from Claude" in the Claude Help Center, at https://support.claude.com/en/articles/10684638. It's separate from the route for general help. Questions or support needs about web search itself, the feature that lets Claude pull current information from the internet into its answers, go to the Online Safety Contacts page. Since you're asking for content to be removed, the report, block, and remove page is the one to use.